**Quieting an agent that announces its steps**

An agent that keeps announcing its next move and writes longer messages than earlier models is showing typical Claude Opus 5 behavior. The remedy is a prompt that says when updates happen and what form they take. One workable pattern has three parts: a single sentence before the first tool call, brief updates only for important findings or changes of direction, and a final message that opens with the outcome and puts supporting detail after it. Claude Opus 5 benefits from this explicit guidance on user-facing progress updates.